# Decision guide: which tier is this Claude Code plugin marketplace in?

Claude Code installs plugins from a marketplace, the catalog it fetches them from. The marketplace's name places it in the official, community, or third-party tier. Claude Code accepts the official and community names for marketplaces sourced from `github.com/anthropics/` repositories.

**Is the name on the official list?** These fourteen names make up the official tier:

- `claude-plugins-official`
- `claude-code-marketplace`
- `claude-code-plugins`
- `anthropic-marketplace`
- `anthropic-plugins`
- `agent-skills`
- `anthropic-agent-skills`
- `life-sciences`
- `knowledge-work-plugins`
- `claude-for-legal`
- `claude-for-financial-services`
- `financial-services-plugins`
- `first-party-plugins`
- `claude-tag-plugins`

**Is it one of the three community names?** `claude-community`, `claude-plugins-community`, and `healthcare` form the community tier. Note that `healthcare` is community while `life-sciences` is official.

**Is it neither?** Then the marketplace is third-party. That includes a marketplace published by a coworker or by your own organization.

**Is it `claude-community` specifically?** That catalog pins nearly every entry to a commit SHA. Where an entry has a pin, Claude Code refuses to install any other commit. A few entries can be unpinned, so the protection is not universal.

**Does the tier settle whether to install?** It does not. The name of a marketplace tells you nothing about what an individual plugin inside it does. Review the plugin before you install it in all three tiers, Anthropic's own marketplaces included.